Although Gareth's token script issues long-lived tokens, a researcher's overnight job on a remote server failed soon after she closed her laptop.

With a credential helper, Claude Desktop checks the token before each turn that the user starts in an SSH remote session. A turn is Claude's work until it finishes responding. In cases such as these, the check doesn't apply, and the Claude Code engine on the host keeps its token until the provider or gateway refuses it:

* `inferenceCredentialHelperTtlSec` is 120 seconds or less. Gareth should keep it above 120.
* Claude Desktop has restarted since the engine started, after a quit or for an update. The researcher should start the long turn in a new session.
* Claude starts the turn by itself. Gareth should allow for the time from her last message to the end of the last such turn.